**Q: Which Python packages should I import before running the spatial transcriptomics examples in the bio-research plugin's scvi-tools skill?**

Four libraries are listed as prerequisites for the DestVI and resolVI workflows in Anthropic's bio-research plugin: `scvi`, `scanpy` (as `sc`), `squidpy` (as `sq`) and `numpy` (as `np`). The setup block also prints the installed scvi-tools version:

```python
import scvi
import scanpy as sc
import squidpy as sq
import numpy as np

print(f"scvi-tools version: {scvi.__version__}")
```

The aliases matter because the later code relies on them. Data loading and quality control use scanpy calls such as `sc.read_visium` and `sc.pp.calculate_qc_metrics`. Spatial plots use squidpy's `sq.pl.spatial_scatter`. The models come from `scvi`, for example `scvi.model.DestVI` and `scvi.external.RESOLVI`.